Five environment variables spare you from passing anything by hand when a container services a claimed work item for a self-hosted Claude Managed Agents environment. `ANTHROPIC_WORK_SECRET` supplies the per-session secret. `ANTHROPIC_ENVIRONMENT_KEY` supplies the key, after the worker's own `environment_key`. The three IDs come from `ANTHROPIC_SESSION_ID`, `ANTHROPIC_ENVIRONMENT_ID` and `ANTHROPIC_WORK_ID`. Thanks to these fallbacks, the Anthropic SDK method `EnvironmentWorker.handle_item()` needs no arguments inside a container launched through `ant beta:worker poll --on-work`.